**Q: Which OpenTelemetry events on Claude Platform can trigger an email, and who receives it?**

The organization's admins are the ones who can receive them. The emails concern destinations, the OTLP endpoints to which the Claude API sends spans, and they fall into two groups.

Configuration events: someone adds a destination, or changes where it sends or what it sends.

Health events: a destination's deliveries keep failing, or the API disables it. The API does that when the endpoint returns a `3xx` redirect or when all deliveries fail for 24 hours.

The health emails are worth acting on quickly, because the API drops spans for a disabled destination and doesn't send them once it is enabled again.